An email sorting tool switched from Claude Opus 5.5 to Claude Fable 5.2 with no errors at all. A week later its developer sees that response times and results have shifted. The requests never specified how deeply the model should think.

The `effort` parameter controls that depth, and the two models have different defaults. Claude Opus 5.5 defaults to `medium`, while Claude Fable 5.2 defaults to `high`. A request with no `effort` therefore runs one level higher after the move. It still succeeds, so the only signs are different cost, latency and results.

Set `effort` explicitly on requests to `claude-fable-5-2` so that the level is a deliberate choice. Then re-run the effort sweep, a comparison of effort levels on the tool's own evals, to find the level that suits email sorting on the new model.